**Rescheduling a Managed Agents deployment from a shell with AWS credentials**

Changing a deployment's cron schedule through Claude Platform on AWS takes six shell variables: `AWS_REGION`, `DEPLOYMENT_ID`, `AWS_ACCESS_KEY_ID`, `AWS_SECRET_ACCESS_KEY`, `AWS_SESSION_TOKEN` and `ANTHROPIC_AWS_WORKSPACE_ID`. The region is used twice, once in the hostname and once in the SigV4 signing option.

```bash
curl https://aws-external-anthropic.$AWS_REGION.api.aws/v1/deployments/$DEPLOYMENT_ID \
    -H 'Content-Type: application/json' \
    -H 'anthropic-version: 2026-10-21' \
    -H 'anthropic-beta: managed-agents-2026-04-01' \
    --aws-sigv4 "aws:amz:$AWS_REGION:aws-external-anthropic" \
    --user "$AWS_ACCESS_KEY_ID:$AWS_SECRET_ACCESS_KEY" \
    -H "x-amz-security-token: $AWS_SESSION_TOKEN" \
    -H "anthropic-workspace-id: $ANTHROPIC_AWS_WORKSPACE_ID" \
    -d '{"schedule": {"expression": "0 9 * * 1-5", "timezone": "America/Los_Angeles", "type": "cron"}}'
```

This command calls the beta Update Deployment endpoint, `POST /v1/deployments/{deployment_id}`.